**Handover note for the new on-call operator: background workflow load**

You are taking over our self-hosted Claude Managed Agents server on Kubernetes, where dynamic workflows (beta) are still on, as they are by default. In a dynamic workflow, an agent handles a big task by writing a script that launches many agents and merges what they return. The server executes that script in the background, and each execution is called a workflow run.

**The number to remember is 128, twice.** We have not changed `scheduler.max_concurrent_turns`. With that setting at its default, a single server can have up to 128 workflow agents working at the same moment, and these come in addition to the 128 other turns it can run. If anyone edits the setting, stop relying on either figure, because both describe the default only.

**When to ask for a bigger server.** One busy afternoon is not the trigger. Raise a sizing request when runs get near 128 simultaneous workflow agents often. The target is then 4 vCPUs and 8 GiB of memory per server, with a further 1 GiB where the Files API is used.

**Seeing what is open.** This command lists the open runs, which gives you session IDs and run IDs:

```bash
kubectl -n cma-server exec deployment/cma-server -- /usr/local/bin/cma-server sched -config /etc/cma-server/config.yaml runs
```

A server values file that sets `earlierNames: true` needs the earlier object names in that command instead.

**What application teams can see.** Developers who want to know how their run is going do not have to come to you. A workflow run has states and events, and their client application can follow both.

**Before you end anything.** Replacing `runs` with `end-run <session-id> <run-id>` ends one run, and an ended run cannot be resumed.